**QuickDesign skill: no ambient-sound lists in Seedance prompts**

The QuickDesign skill (anthropics/claude-plugins-community) advises leaving its lines "No music score. No subtitles or on-screen text." unexpanded in prompts for Seedance 2.0 reference-to-video (R2V). It also warns against listing the ambient sounds that should remain, such as street noise, café chatter, dish clatter, an espresso machine or footsteps. According to the skill, Seedance produces natural ambient sound on its own, and an enumeration makes the model treat the list as a script, so the audio comes out feeling staged. Its advice is to "Trust the model."